**v1 has a positive mean delta in my hillclimb state file, yet `significant` is false. How can it be better and not significant?**

The flag depends on the confidence interval, and a positive mean doesn't decide it. In a hillclimb `PairedDelta` (state schema v2), `ci_lo` and `ci_hi` bound a Wald confidence interval computed over the per-case deltas, each being the variant's mean minus the reference's mean for one case. The boolean `significant` is true when that interval excludes zero.

```json
{ "mean": 0.3, "ci_lo": -0.1, "ci_hi": 0.7, "n": 40, "significant": false }
```

This interval runs from -0.1 to 0.7, which contains zero. Bounds of 0.1 and 0.5 would exclude it and make the flag true. The renderer uses `significant` to gate cell heat-tinting, so within-noise cells stay neutral.